**A style guide for one app, a parts manual for another**

Two products at an appliance maker include a long reference text in every Claude API request. The copy-editing tool applies most of the brand style guide on nearly every call. The technician helper sends a full service manual to answer questions about a single part.

Moving a document behind a tool or skill lets Claude retrieve sections on demand, which suits the service manual. The style guide should stay inline: when most calls consult most of a document, retrieval gains little, and a document in the cached prefix (the repeated opening of the request under prompt caching) is cheap.

The manual's move must still pass the eval. If it shows misses on cases that hinge on rules Claude now has to go looking for, keep the manual inline. Discovery turns spent fetching can also cancel the savings.